# Checklist: Create, Rename and Delete Operations in the Anthropic Java SDK

Run through these items before upgrading Java code that manages Admin API keys, Claude Tag resources, skills or message batches with the Anthropic Java SDK.

**Admin API keys**

- [ ] Find every call that deletes an Admin API key. Version 3.22.0 (2026-12-14) introduced deletion, and version 3.26.0 (2026-12-21) removed that endpoint.
- [ ] Note what else 3.22.0 added: reading, updating and listing Admin API keys, a `key_type` field, and filtering of the API key list by type and principal.

**Claude Tag Bundles**

- [ ] For read-only repositories in Claude Tag Bundles, require 3.22.0 or later.
- [ ] For creating or renaming a Claude Tag Bundle, require 3.27.0 (2026-12-22) or later.
- [ ] For Claude Tag Bundle credentials and domains, require 3.27.0 or later as well.

**Identifiers in delete responses**

A resource-named ID field carries the name of its resource, as `skill_id` does, in place of the generic `id`. The SDK added such fields and deprecated `id` over three releases.

- [ ] Replace `id` with `skill_id`, `message_batch_id`, `telemetry_destination_id` or the similar field for the resource, as added in 3.22.0.
- [ ] Replace `id` in Claude Tag delete responses, which gained their named fields in 3.25.0 (2026-12-18).
- [ ] Recheck the remaining delete calls against 3.26.0, which extended named fields to more delete responses.

Code that deletes a skill and logs the result, for example, should log `skill_id` once it runs on 3.22.0 or later.